A firmware engineer named Tobias wants Claude to read the build logs on his laptop and query a test-results database that answers only on the office network. At the moment he copies excerpts into the chat by hand.

He can package a local MCP server as an MCP Bundle (`.mcpb`), a zip archive that Claude Desktop installs in one click. The server inside the bundle runs on the user's own machine and communicates over stdio transport. Because it runs there, it can reach local files, locally installed tools, and systems behind the user's firewall, and it needs no cloud infrastructure to do so. Tobias builds a stdio MCP server that reads the log directory and queries the database, packs it with its `manifest.json`, and double-clicks the `.mcpb` file to install it in Claude Desktop.